The `results.jsonl` file of a Claude API eval is the wrong destination for an attempt that failed without scorable output. Putting one there does three kinds of harm. It occupies the `(case, rep)` slot, the position for that repetition of that case. It blocks resume of the run. It also scores a plumbing problem as if the model had failed. Such attempts belong in the `errors.jsonl` sidecar, tagged with a failure class.